**Listing spend limits from PHP**

A PHP application that needs to retrieve a list of spend limits through Anthropic's official PHP library depends on a release from the end of September 2026. Support for the list spend limits endpoint was added on 2026-09-30, and the release of the Anthropic PHP SDK that introduced it was 0.54.0. A project pinned to 0.53.0 is one version short of that addition.